**Q: Two scripts call the Claude telemetry destinations API and get differently named fields back from the same org. What decides that?**

A request header decides it. Look for this one in each script:

```
anthropic-beta: telemetry-destinations-2026-08-11
```

Requests that include it keep working, and their responses use the field names from the beta, such as `delivery_health.last_error`. SDK and CLI versions released during the beta fall into this group. Requests without the header get the new names, such as `delivery_health.traces.last_error`. Most likely one script sends the header, directly or through a beta-era SDK or CLI, and the other doesn't. To migrate, remove the header and read the new names. With the SDK or CLI, upgrade and move the calls out of `beta`.